**Getting a subagent to reuse and record what it learned (Claude Code)**

Suppose a review subagent in Claude Code has a `memory` field, which gives it a directory that lasts across conversations while auto memory is enabled, and you want it to draw on earlier lessons. Ask for that explicitly and name the subagent with an @-mention: `@agent-code-reviewer Review this PR, and check your memory for patterns you've seen before.` Saving new lessons works the same way, and the place to ask is the opening prompt of the task: `@agent-code-reviewer Review this PR, then save what you learned to your memory.`